**Q: I'm in sales and can't code. Claude Managed Agents is only for developers, right?**

A: One sales rep found otherwise. Shahboz Ibragimov, a business development representative on Anthropic's Japan team, held the same assumption because the docs talk about schedules, tools and credential vaults. In his October 2026 article he wrote that he didn't need to be a developer after all. He described each agent's job in plain language, Claude wrote a few short setup scripts, and he ran those from the terminal on his laptop. He has had no infrastructure to look after since then, he said. His agents already existed and only had to be moved over. For people starting from scratch, he noted that the Console also has a quickstart with ready-made agent templates.